**Q: Admin here. Can I make Claude for M365's auto-open default to off for our users, and will that override what they've picked?**

You can change the default, but not existing choices. The **In files where you've opened Claude** setting is on until a user changes it, and turning the default off with the `auto_open.default_on` feature control makes it start off.

It also starts off when the add-in cannot confirm the administrator's settings for the connection in use, for example when a user chose to keep a connection while the deployment named another one.

In both cases the user can still turn the setting on. Once a user has made a choice, that choice stays in force even if an administrator changes the default later.